By the third turn of a standard Claude API conversation, the input holds the first user message and its reply, the second user message and its reply, and the new user message. Nothing from the earlier exchanges has been dropped, and the third reply will itself become input for the next turn. This behavior of the context window is called progressive token accumulation. A rolling "first in, first out" scheme is another way to manage the window, one that chat interfaces like claude.ai can use.